Tomás, a freelance developer maintaining a client's Claude Tag setup, has the identifier of one stored login written in his notes. He wants to look at that single entry, and he also hopes to copy its password, which the client has lost.

The Get Bundle Credential endpoint in the beta organization API handles the first wish. It gets one credential of a Claude Tag Bundle, which holds the credentials that sessions using it rely on. He supplies both the Bundle's identifier and the credential's identifier:

```
GET /v1/organizations/claude_tag/bundles/{bundle_id}/credentials/{credential_id}
```

The second wish cannot be met this way, because the endpoint returns no secret. Listing the Bundle's credentials would not help either, since that call also returns no secret, and no response returns the secret given at creation.